**What's the hard cap on strict tools per request?**

*Building an agent on the Claude API with a large tool catalog. What fixed numbers limit structured outputs schemas?*

There is one explicit complexity limit: 256 tools with `strict: true` in each request. That flag turns on strict tool use, which shares its JSON Schema limitations with JSON outputs.

Two caveats matter. First, some rules and limits differ on Claude 5.5 and earlier models, so don't assume this is the full picture there. Second, staying at or below 256 doesn't guarantee acceptance. The API also applies internal limits to the size of the compiled schemas, which return a 400 error when exceeded, and it enforces a compilation timeout of 180 seconds.